The token bucket algorithm is the method that the Claude API uses for rate limiting. Rate limits are the maximum requests per minute (RPM) and tokens per minute (TPM) that belong to an organization's usage tier. Details on the algorithm, along with limits and tiers, are in the Rate limits guide at `https://platform.claude.com/docs/en/api/rate-limits`.